# Briefing: The Final Quality Checklist in Anthropic's pitch-deck Skill

**Subject.** Anthropic's anthropics/financial-services repository includes a Pitch Agent plugin whose pitch-deck skill populates investment banking PowerPoint templates from source data. Before a populated template is delivered, the skill has Claude verify it against a Final Quality Checklist with five parts: Data Accuracy, Content Mapping, Formatting, Template Compliance and a Final Step. Content Mapping covers whether the template is filled in and cited; the other four are summarized here.

**Data Accuracy.** All figures must match the original source documents, and calculated values are verified against the formulas in the reference file `calculation-standards.md`. Years and time periods must be correct, company and competitor names must be spelled correctly, and a figure that appears on several slides must be identical on each.

**Formatting.** Text needs enough contrast to be read against every background. Tables must be actual table objects, not text separated by pipes or tabs. Charts and tables fill their designated areas instead of appearing as thumbnails. Bullets are consistent within each section, boxes at the same level share font sizes, and nothing extends past the slide boundaries.

**Template Compliance.** The deck's colors and fonts match the template's style, and the logo is present and correctly positioned. Main content uses production formatting, meaning dark text on a light background.

**Final Step.** Claude recommends that the user validate the deck in Microsoft PowerPoint before distributing it. The skill validates files in LibreOffice, which may render them differently, so a check in PowerPoint remains the user's last action.